The README of an open-source birdwatching journal has a one-line summary of the feature that stores each user's sightings across chats: "HIPAA and ZDR: both limited on some models." A contributor suspects that the line merges two separate statuses and wants to correct it.

He is right. The journal uses Claude's memory tool, through which Claude reads and writes files under `/memories` in storage that the application runs. Its HIPAA status is simply "Eligible", with no qualifier and no extra details attached. The model-related caveat belongs to the other status: for zero data retention (ZDR), the tool is eligible but restrictions apply to Covered Models.

An accurate README splits the line in two. HIPAA is eligible, and ZDR is eligible with restrictions for Covered Models. Both statuses apply to `/v1/messages` requests that include the `memory` tool.